Finance wants a code-review bot's Claude spending moved onto the company's AWS bill. The bot's maintainer hesitates, since it relies on a capability that is still pre-release, and she fears losing it or waiting for AWS to add it.

Claude Platform on AWS fits this case. Anthropic operates both it and the first-party Claude API, and it uses Claude API endpoints directly, with billing through AWS Marketplace. The result is full feature parity with the first-party Claude API, apart from the documented feature limitations. Most new features and beta headers become available without a separate integration step.

To use a beta feature, the bot passes the standard `anthropic-beta` header, just as it does on the Claude API. "Most" leaves room for exceptions, so she should look for her specific beta feature among the Claude Platform on AWS feature limitations before moving traffic.